Prompt cache pre-warming has a three-part test on the Claude API, and all parts must pass before a `max_tokens: 0` warm-up request is worth its cache-write charge. First, users can see first-request latency, as in chat, voice or other interactive use, not background jobs. Second, the shared prefix is large enough that a cold write is noticeably slow. Third, a moment exists before traffic to send the request: app startup, worker boot, post-deploy or the start of a scheduled window.